**Q: I uploaded a few shots of the same product: front, top and a close-up. When Claude generates with QuickDesign, will it use them all or just summarize them in the prompt?**

It is instructed to use them all. The QuickDesign skill gives Claude a hard rule for nano-banana-2 image edits and Seedance 2.0 R2V videos: when a user has uploaded multiple photos of the same subject, every one is passed as a reference image. The rule's examples are a product from front, top and detail, an actor in two outfits, and a setting from two angles. The skill calls it a regression to describe those extra details in prose instead. Its reason is that the model has to imagine what the prose meant and almost always invents details that don't match what the user has.